Lucía reviews open-source code for her team before they borrow from it. While reading through the Claude Cookbooks, she finds something that looks like a vulnerability, and her first instinct is to open a public ticket on the repository so that it gets noticed.

The contributing guide of the anthropics/claude-cookbooks repository gives a different route. Its security rules say: "Report security issues privately to security@anthropic.com". Lucía should therefore email her finding to that address.

The guide treats this separately from ordinary help. For general questions and problems it points contributors to GitHub Issues and the Anthropic Discord, while security reports have their own private channel. The instruction sits alongside the guide's two other security rules, which are to never commit API keys or secrets and to use environment variables for sensitive data.